Once given a set of tools, the tool runner in Anthropic's SDKs (beta) works automatically in four areas:

1. **Execution:** a tool is run when Claude calls it.
2. **Request/response cycle:** the runner handles it.
3. **Conversation state:** the runner manages it.
4. **Type safety and validation:** the runner provides them.

The fourth item has an exception in the TypeScript SDK. For tools defined with `betaTool()`, the JSON Schema helper, the input Claude generates is not validated at runtime, so any needed validation belongs inside the tool's `run` function.